**`trigger_phrase` separates the GitHub Action from Code Review**

`trigger_phrase` is an input of the Claude Code GitHub Action that sets the phrase the Action starts on; the default is `@claude`. In a repository that runs the Action in interactive mode and also uses Claude Code Review, setting `trigger_phrase` to a different phrase stops `@claude review` from starting both. A second edit goes with it: each `@claude` in the workflow's `if` condition must be replaced with the new phrase, so that the Action starts on that phrase instead.